A sales vice president asked for a simple dashboard two months ago and still has nothing, and she wants to understand why the data team is so slow. Anthropic's Matillion case study describes this as a common problem: executives requesting dashboards and analysts needing new data sources often wait weeks or months, because data engineering had become a critical bottleneck. The case study said generative AI adoption was significantly increasing the load. Data teams must build the pipelines that feed AI processes while also handling the flood of data those systems generate. Matillion recognized that traditional approaches couldn't scale to this demand and built Maia, its Claude-powered assistant, which creates pipelines from plain-English descriptions so analysts can serve themselves.